**My Admin API key has `read:plugins`. I figured I could set `organization_id` to our sister organization and see its plugin marketplace, but I get a 404. Why?**

A `read:plugins` key can't read across organizations on this endpoint. In the Claude Enterprise Plugins API, Get Plugin Marketplace (`GET /v1/organizations/plugin_marketplaces/{marketplace_id}`) lets only one kind of key name a different organization: a `read:org_audit` or `read:compliance_org_data` key created for all of a parent organization's linked organizations, which can read that parent's child organizations. Every other key may pass only its own organization's ID in the `organization_id` query parameter, and naming another organization returns a 404. Having one of those two scopes isn't enough unless the key was also created for all linked organizations.